The head of an early-stage drug discovery team is planning next quarter and sees months blocked out for background reading. She asks what time savings other researchers have reported from AI research agents.

Anthropic's case study on FutureHouse, a nonprofit whose agents are powered by Claude, reported two concrete benefits for researchers. Literature reviews were completed in days instead of months, and drug discovery teams identified promising candidates more efficiently. The case study gives no figure for the second benefit. It ties both to the agents' nonlinear way of working, in which they evaluate what they find and search again when needed. It also says that automating information-intensive tasks frees researchers to focus on creative hypothesis generation. These are the case study's claims about FutureHouse's agents.